The `compaction` request parameter, added to the Messages API on the Claude API on September 14, 2026 in beta (`compact-2026-09-04` header), returns a block summarizing the messages sent. It left three things in the developer's hands. You choose when to compact. The request can run in the background. Recent turns can stay word for word after the summary, and on models with preserved thinking, the thinking in those kept turns can stay valid.